**Checking SNOMED CT codes and moving through the hierarchy with Claude**

Someone holding a SNOMED CT code may need to confirm that it exists and is active, or to see its ancestors, children and descendants in the hierarchy. Another person may start from a name or a code and want the matching concept, or may need a subsumption test to learn whether one concept falls under a second. Claude handles each of these clinical terminology tasks through the SNOMED CT Terminology connector.